Learning style and challenges is an area of the self-reflection exercise in Claude Academy's AI Fluency for Students course. Students consider how they learn best, whether visual, verbal, hands-on or some other way. They also identify the aspects of learning they find most challenging, where they typically need the most help or support, and what motivates them to learn and persist through difficulties.